**I grepped for everything I could think of while porting to `anthropic` 1.x in Python. Is there some second check to tell me what I missed?**

Run a type checker. Almost every edit needed to go from `anthropic` Python SDK 0.x to 1.x is mechanical, and `pyright` or `mypy` flags nearly all of them. Compare the checker's output with your search results, and look at any call site that appears in one list but not the other.

Two cautions apply. Install 1.x first, because the flags appear once 1.x is in the environment. Also, "nearly all" is not "all", so keep your searches. HTTP mocks and tracing tools that patch `httpx`, for instance, silently stop seeing SDK traffic because 1.x uses `httpx2`.